# Handoff note: three cloud accounts still open

**From Aisha to Ben. Subject: linking our cloud accounts in Anthropic's Verification Portal for Claude Platform**

**AWS account (my browser only).** On my **Linked accounts** page, this one reads **Verification failed**, so my next step is **Retry verification**. You will see it as not linked. The portal saves an attempt only in the browser of the admin who began it until verification succeeds, which means that my progress doesn't show on your screen.

**Google Cloud project.** Our domain-restricted sharing policy, which permits IAM grants only to members of our organization, blocked the command. The Google Cloud organization admins changed it at 16:50 so that the project can grant a role to Anthropic's verifier service account. Such a change can take up to 15 minutes to apply, so rerun the command after 17:05. Had the policy been able to allow only whole organizations, we would have needed the ID to allow from our Anthropic account team.

**Azure subscription.** Access was verified, but the portal said “No Claude usage found in Microsoft Foundry for this subscription”. Our own customers don't use Claude through our product, so the check was whether we use Claude in that subscription. No Claude model is deployed there. Deploy one, then link again. If you find a deployment that I missed, contact the account team instead. Don't change the Azure setup.

**Statuses you may meet tomorrow:**

- **Waiting for verification:** click **Continue verification**.
- **In progress:** wait while Anthropic shares our existing user profiles with the account.
- **Taking longer than expected:** that sharing has stalled. Should the status stay, write to the account team or Anthropic support.